A parking-garage operator's Go billing service reaches the Claude API through a shared in-house HTTP wrapper that every team has to use, so adopting the Anthropic SDK is off the table. The developers match Claude requests to their own traces by comparing timestamps, which is slow and unreliable.

The SDK is not required to link Claude API spans to an application's OpenTelemetry trace. A span is one timed operation, and trace context identifies the active span. With raw HTTP or any other client, the program writes that context into the outgoing request headers itself:

```go
propagation.TraceContext{}.Inject(ctx, propagation.HeaderCarrier(req.Header))
```

Here `ctx` holds the active span and `req` is the request headed for the Claude API. `HeaderCarrier` wraps the request's headers so that `Inject` can write to them. Both names come from `go.opentelemetry.io/otel/propagation`. One such line inside the wrapper covers every request that passes through it.